Reaching Claude through a secure proxy without exposing sensitive data is one of the benefits Anthropic's case study ties to Amazon Bedrock's single-tenant deployment model. Others are fine-grained control over how data is handled for compliance, a direct connection to the AWS security tools a customer already runs, and full isolation of data in the customer's own AWS environment. The customers who receive these are those of Panther, a security monitoring platform for the cloud.